Before approving a teammate's change, Amara hesitates. The change gives their automated security review a file with two new kinds of checks, and she worries that supplying it will switch off the built-in checks for things like SQL injection.

It will not. In the Claude Code Security Reviewer Action, a GitHub Action that uses Claude to review pull requests for vulnerabilities, the file given through the `custom-security-scan-instructions` input is appended to the security audit prompt, the text that tells Claude what to check. The custom text goes in after the default "Data Exposure" category.

Because the instructions are added and nothing is removed, all default categories are still checked. The custom categories extend the default scan and do not replace it. Amara's team gets the built-in coverage plus the two new categories, and her teammate has no need to copy the defaults into the file.